A senior underwriter at a commercial lender reviews the summaries that junior staff prepare before a credit committee meets. His recurring complaint is that a number appears in a summary with no sign of where it came from, and someone has to hunt through dozens of pages and spreadsheet tabs to confirm it.

He is considering CREparser Deal Review, a Claude marketplace plugin that reviews rent rolls, T12 operating statements, offering memoranda, loans and leases. According to its marketplace listing, every figure is "cited to its source page or cells." The wording covers both kinds of location: a page in a document, or cells in a spreadsheet. If a review reports a tenant's rent or a loan amount, the citation tells him which page or cells to open, and he can check the figure against the original directly.